**Fill in the blanks: the async streaming helper in the Anthropic Python SDK**

Complete the four gaps so that the program prints Claude's text as it arrives and then dumps the finished message as JSON.

```python
import asyncio
from anthropic import AsyncAnthropic

client = AsyncAnthropic()

async def main() -> None:
    async with client.messages.___A___(
        max_tokens=1024,
        messages=[{"role": "user", "content": "Explain tides briefly."}],
        model="claude-opus-5-6",
    ) as stream:
        async for text in stream.___B___:
            print(text, end="", flush=True)
        print()
        message = await stream.___C___()
        print(message.___D___())

asyncio.run(main())
```

**Answers**

- A is `stream`. The helper is a context manager, which explains the `async with ... as stream:` around it.
- B is `text_stream`, which yields the text to print piece by piece.
- C is `get_final_message`. It is awaited on the async client and produces the final message.
- D is `to_json`, called on that message.

**Follow-up 1.** A classmate puts `create` in gap A and adds `stream=True`. What did they mix up?

They reached for the other streaming style. On `AsyncAnthropic`, that style is written `stream = await client.messages.create(..., stream=True)` followed by `async for event in stream:`. On the synchronous `Anthropic` client it is the same call without `await`, followed by `for event in stream:`. It yields the raw Server-Sent Events (SSE) stream as events, and you can inspect each one with `event.type`.

**Follow-up 2.** Why does this exercise call for the helper?

The task asks for the complete message at the end. `client.messages.stream(...)` provides accumulation, SDK-specific events and that final message. The `stream=True` form uses less memory because it builds no final message object, which suits programs that only consume events.